**Q: Fastest way to install a plugin from inside a Claude Code terminal session? I already know which one I want.**

Give `/plugin install` both the plugin's name and its marketplace (the catalog it comes from), joined by `@`:

```text
/plugin install commit-commands@claude-plugins-official
```

Claude Code then installs the plugin at user scope, which makes it available to you in every project on that machine, and it skips the confirmation step. Picking the plugin from the command's suggestion list has the same effect. This direct install requires Claude Code v2.1.339 or later.

Because there is no confirmation, you don't get to review the plugin or choose another scope. For those, run the command with the plugin's name alone and don't pick a suggestion.